# Worked example: from code review to a delivered report in Claude Code

A developer is running Claude Code in a cloud session with code-review instructions active. She wants a review of a branch, followed by a written report in the Claude app.

**Research.** The branch depends on a library, so Claude runs a web search with `WebSearch`. It then passes the URL of the library's changelog to `WebFetch`, which fetches the content at that address.

**Findings.** The active code-review instructions tell Claude to call `ReportFindings`, which is the condition under which Claude uses that tool. It reports the findings as a structured list that Claude Code can render. Every finding has a file, a summary, and a failure scenario, and Claude can add an optional `category` slug. One finding in this review names `src/cart.js` as the file, summarizes that an empty cart isn't handled, describes checkout crashing when no items remain, and carries the slug `correctness`. A second finding, about an untested branch, uses `test-coverage`.

**Report.** Claude saves a summary as `review.md` using `Write`. That tool creates or overwrites files, so the developer chose a name that wasn't already in use.

**Delivery.** `SendUserFile` delivers `review.md` to the Claude app with a short caption, which is optional. Diagrams and screenshots can be delivered in the same way. The tool is available here because it requires a cloud session, the desktop app, or Remote Control. In a cloud session, as with Remote Control, the file passes through Anthropic-hosted infrastructure. Most sessions on third-party providers have the tool turned off.